**Q: I pass an MCP server through the `mcpServers` option in my own code, so I expected its `source` to be `sdk`. It says `dynamic`. Why?**

Passing a server from code doesn't make it an `sdk` server. In the TypeScript Agent SDK's `McpServerProvenance` (v0.3.274 or later), `source` records where a server's definition came from, and `sdk` applies only to in-process servers that your application registered. Any other server that you pass in the `mcpServers` option reports `dynamic`.

Two other mappings are useful to know. A server defined in `.mcp.json` reports `project`. A server that a plugin provides reports `plugin`, and its `name` is scoped in the form `plugin:<plugin-name>:<server-name>`, so it includes the plugin's name as well as the server's.